**Our finance lead is in every workspace. Can I trim that down?**

*She shows up as Workspace Billing across our whole Claude Platform organization. I never added her anywhere, and I'd like to drop her from our sandbox workspace.*

She appears everywhere because she holds the organization `billing` role. That role gives its members Workspace Billing automatically, and it is the only way anyone gets Workspace Billing, since nobody can assign it by hand. As long as she keeps `billing`, you can't remove her from the sandbox or any other workspace, and you can't switch her to a different workspace role. The single permitted change is upgrading her to Workspace Admin. For any other adjustment, her organization role has to change first.